Choosing a Claude model that can stream a summary of its reasoning before the answer means picking from five families.

- Fable: `claude-fable-5-2`, `claude-fable-5-1`, `claude-fable-5`
- Mythos: `claude-mythos-5-2`, `claude-mythos-5-1`, `claude-mythos-5`, `claude-mythos-preview`
- Opus: `claude-opus-5-6`, `claude-opus-5-5`, `claude-opus-5`, `claude-opus-4-8`, `claude-opus-4-7`, `claude-opus-4-6`, `claude-opus-4-5-20251101`
- Sonnet: `claude-sonnet-5-6`, `claude-sonnet-5-5`, `claude-sonnet-5`, `claude-sonnet-4-6`
- Haiku: `claude-haiku-5-5`, `claude-haiku-4-5-20251001`

All of these model IDs support streaming thinking summaries on Claude Platform.